"Coverage Types & Definitions" is Section 1 of the sample Acme Insurance manual in the `cost_optimization/assets` folder of Anthropic's Claude Cookbooks. As the opening part of the manual, it defines the auto coverage types of the made-up insurer and gives each one a code. The types are collision (COV-COLL), comprehensive (COV-COMP), liability (COV-LIAB), uninsured/underinsured motorist (COV-UM / COV-UIM), personal injury protection (COV-PIP), rental reimbursement (COV-RENT) and full glass (COV-GLASS). These definitions are sample data for a fictional company.